A user who wants a graphic exported at a particular size, and who also wants to edit it afterward, needs both the exported file and the SVG code behind it. One plugin in the Claude marketplace is described as supplying the two together. Claude either works from the user's existing SVG or draws a new one, exports it at the required size, and hands over the SVG code for later changes. That plugin is SVG Logo & Icon Maker.